**Q: I'm new to Claude Desktop on 3P. My finished reports have to end up in a network folder that Windows keeps offline with Offline Files. What's the safe way to have Claude help with them?**

Do the work in a folder on your computer's `C:` drive, and when the task is finished, copy the results to the network folder yourself.

The reason is a file-loss risk in Claude Desktop on third-party (3P) on Windows. When a task runs in a network folder kept available offline through Offline Files, a shell command meant to rename or save a file can end up deleting it from your computer and from the file server, even without your approval to delete. So leave that network folder unattached and attach the local one.